Projects is a feature of Grok Build, the AI coding platform listed on Claude Marketplace. The listing calls it "a multi-agent, multi-teammate workspace". Projects gives engineers, PMs and designers one shared space and one shared context, where they build side by side with agents. Shared projects are also where the listing says teams do their planning.